# RBAC Groups in the Claude API: An Overview

The Claude API includes a set of beta organization endpoints for working with RBAC Groups in a Claude Enterprise tenant. An RBAC Group has an ID, a name, a source type and a membership made up of Users. All of the endpoints share the base path `/v1/organizations/rbac_groups`, and together they cover two jobs: managing the groups themselves (create, list, retrieve, update and delete) and managing who belongs to them (list, add and remove members).

## The collection path

Two operations use the base path with nothing appended. A `POST` to it creates a new RBAC Group in the tenant, and any group made this way is given the source type `"direct"`. A `GET` to the same path lists the RBAC Groups in the Claude Enterprise tenant.

```
POST /v1/organizations/rbac_groups
GET  /v1/organizations/rbac_groups
```

## Reading one group

Appending a group's ID narrows the request to that group. The placeholder `{rbac_group_id}` stands for the ID, and a `GET` on this path retrieves the single RBAC Group it identifies.

```
GET /v1/organizations/rbac_groups/{rbac_group_id}
```

## Reading a group's members

Membership has its own sub-path, `/members`, beneath the group's ID. Sending a `GET` there lists the members of that RBAC Group.

```
GET /v1/organizations/rbac_groups/{rbac_group_id}/members
```

The three read operations therefore answer three different questions: which groups exist in the tenant, what one particular group is, and who is in it.